**Troubleshooting: Claude Tag after limiting it to approved channels**

These entries cover Claude Tag, the Claude app for Slack, at a healthcare organization on the Enterprise plan that turns Claude on only in channels approved as free of protected health information (PHI). Settings are at `claude.ai/admin-settings/claude-tag`.

**Claude still answers in a channel after Respond in all channels was turned off.** That switch, on the **General** tab of **Claude's access > Channels > Slack**, is overridden by a workspace's or channel's own **Enable Claude Tag** setting. A leftover from an earlier pilot will keep Claude active. Open the page for the channel or its workspace on the **Channels** tab and click the **Use inherited setting** link beneath the switch.

**A member invited `@Claude` and got a notice instead of an answer.** This is expected in a channel that isn't approved. Any workspace member can send the invitation, but Claude stays silent there, and an @-mention returns a notice that Claude is disabled in that channel.

**An approved channel shows that same notice.** Open the channel's page on the **Channels** tab and turn on **Enable Claude Tag in this channel**. If the channel is missing from the tab, it has to be set up before you can switch it on.

**Claude Tag isn't available to the organization at all.** Check for Zero Data Retention (ZDR), customer-managed encryption keys, or the HIPAA configuration applied to Claude Code (local mode) and Cowork (local mode). Each of these rules Claude Tag out. Your account team can discuss creating a separate Claude organization without those policies, to which you would connect the Slack workspace instead.